An auction house for rare stamps wants a one-paragraph price estimate per lot, built from decades of past sale records fetched in dozens of successive lookups. The finance lead asks whether token spending will grow with every record retrieved.

With programmatic tool calling (PTC) on the Claude API, token cost scales with the script's final output and not with the intermediate tool results. In PTC, Claude writes code that invokes tools as functions inside the code execution container. Each batch of sale records goes back to that running code, and only what the script finally outputs returns to Claude. A script that boils the history down to a short price summary keeps the output small.

PTC suits workflows with many sequential tool calls or large intermediate results, and the stamp estimate has both.